Conversation content and tool outputs delivered to a self-hosted worker for Claude Managed Agents, which is in beta, stay in your environment, and you decide how long they are kept and when they are redacted or removed. Anthropic can't see what the worker does with them and can't impose retention there. From the moment of delivery, that session content sits outside Anthropic's data lifecycle controls.